Three small Python assistants keep a podcast studio running: one books recording rooms, one assigns editors, one tracks loaned microphones. Each repeats the same cycle around the Claude API: send a request, check whether Claude asked for a tool, run it, add the result, send again.

That cycle is the agentic loop, and the SDK's tool runner, part of the beta messages client, performs it. It calls the API, checks `stop_reason`, runs the requested tools, appends the results and repeats. The developer supplies each tool as a function, hands over the list, and takes the final message when the loop ends.

```python
import json
import anthropic
from anthropic import beta_tool

client = anthropic.Anthropic()

@beta_tool
def list_room_bookings(date: str) -> str:
    """List recording room bookings on a given date.

    Args:
        date: Date in YYYY-MM-DD format.
    """
    return json.dumps({"bookings": []})

final_message = client.beta.messages.tool_runner(
    model="claude-opus-5-6",
    max_tokens=1024,
    tools=[list_room_bookings],
    messages=[{"role": "user", "content": "Is a room free on 2026-04-02?"}],
).until_done()
```